Ravi, a bookkeeper, wants Claude to update invoices stored on his office PC while he directs the work from a browser elsewhere. It reaches one folder but not another, and one evening it reaches neither. A Claude Cowork session in the cloud can read and write local files under three conditions: Claude Desktop is open on the computer, the folder is one he has connected, and the access stays within permissions he has already set. The unreachable folder was never connected, and on that evening the app was closed. Ravi should connect the second folder and leave Claude Desktop open. The same need for an open desktop app applies to local connectors, including any plugins that use them.